**`strictKnownMarketplaces` and `blockedMarketplaces` in Cowork**

`strictKnownMarketplaces` and `blockedMarketplaces` are marketplace lists that an administrator can set in the claude.ai admin console. claude.ai applies them whenever anyone adds a marketplace from a git repository, either on claude.ai or from the **Customize** or **Plugins** page of Cowork in the Claude Desktop app. The check holds for every place a Cowork session can run: on the user's machine, in a full VM sandbox, or remotely.